Amara's chat app plays a chime when the agent finishes answering a user. It also chimed when the agent followed up on a task notification that nobody had typed, which confused people. She tried counting sent messages to guess which results were real replies.

The `origin` field in the Claude Agent SDK for TypeScript replaces that guesswork. Version 0.2.126 added `origin` to result messages, both `SDKResultSuccess` and `SDKResultError`. The field forwards the `SDKMessageOrigin` of the message that triggered the result, so consumers can distinguish user-prompted results from `task-notification` followups.

On 0.2.126 or later, Amara reads `origin` on each result message. She plays the chime for user-prompted results and updates the screen quietly for `task-notification` followups. Since error results carry `origin` too, she can sort failures the same way.